**Q: My manager wants a status update on Enterprise Frontier Safeguards, and nobody remembers how far we got. Can I work it out from the UI?**

Usually, by reading the button labels. Start with the Programs page in the Claude Console: a **Configure** button for **Enterprise Frontier Safeguards** (EFS, in beta) means the organization has access. Otherwise, look at the **Enterprise Frontier Safeguards** card in the Verification Portal (portal.anthropic.com). **Apply** tells you that your company still needs to apply. **View** tells you that an application was already submitted and you're waiting for the decision. If you can't sign in to the portal, or nothing there explains the missing access, ask your Anthropic account team or contact Anthropic support.